# How to plan a Claude agent that enters orders into a supplier portal

This plan suits a job in which Claude reads a stored price list, works in a supplier's ordering interface and records the outcome in your system.

1. **Pick the tool that matches the interface.** A portal made of webpages calls for the browser use tool, with which Claude navigates, reads and interacts with pages in your own browser environment. A desktop application calls for the computer use tool, which gives Claude screenshots plus mouse and keyboard control of a desktop environment.

2. **Supply the environment and connect it.** The Anthropic Python and TypeScript SDKs include browser and computer use toolsets. These classes link either tool to a browser or desktop that you provide.

3. **Upload the price list once.** The Files API lets you upload a file a single time and point to it by `file_id` in later requests, so each ordering run can refer to the same upload. The Files API also downloads files that skills or the code execution tool create.

4. **Define custom tools for your own system.** A custom tool has a name, a description and an input schema. You might define one that checks stock and one that logs an order number. Claude only asks to call these tools, and your code runs them and returns the result.

5. **Handle more than one call at a time.** With parallel tool use, a single Claude response can call several tools. Write the handler to run every requested call and return a result for each.